`/goal` in Claude Code sets a completion condition, and its evaluator belongs to the hooks system. Two hook settings make the command unavailable. The first is `disableAllHooks`, when its value is `true` after settings precedence has been applied. The second is `allowManagedHooksOnly`, when it is set in managed settings. Either one is sufficient, and both apply in addition to the workspace trust rule that `/goal` shares with hooks in settings files.